**Q: Do I need to generate an API key to log in to the Claude Science desktop app on Windows?**

No API key is required. The Claude Science desktop app signs you in with your Claude account. When the app runs in its own window, on Windows or on a Mac, click **Sign in on the web** and confirm with **Continue**. The app then opens claude.ai in your default browser. After you approve the sign-in there, Claude Science carries on in its own window.

These steps describe the old standalone app, which has closed. Claude Science is now in Claude, and access to the desktop app ended on December 16, 2026 (January 8, 2027 for Enterprise).